By July 21, 2026, Anthropic's security reviews at the coding stage were happening during code generation, where the team had started by running `/security-review` as a last step before a pull request. Deputy CISO Jason Clinton wrote that Claude checks the conversation and code along the way, proposing security improvements and fixing common vulnerabilities without leaving the session. This behavior depends on having a security guidance plugin installed.